# How to Create a JSON Schema for a Claude Tool Function in Four Steps

This procedure produces the JSON schema that describes a Python tool function's arguments to Claude on Amazon Bedrock. It works for any function. The running example is this one:

```python
def process_data(ids, profile, primary_id, value):
    pass
```

**Step 1: Write a dictionary with sample data.** Include all of the function's keyword arguments, each with a sample value.

```python
{"ids": [1], "profile": {"active": True}, "primary_id": "abc", "value": 20}
```

**Step 2: Convert the dictionary to JSON.** The main change is that Python's `True` becomes JSON's lowercase `true`.

```json
{"ids": [1], "profile": {"active": true}, "primary_id": "abc", "value": 20}
```

**Step 3: Generate the schema with an online converter.** Search for "JSON to JSON Schema converter" and choose one of the many free tools. Paste in the JSON, and the converter analyzes the sample data and builds the schema structure automatically. Delete any `$schema` declarations from the result, since they are not needed.

**Step 4: Add descriptions.** Give every property a `description` key with detailed text. In this example that means `ids`, which is an array of numbers, and `primary_id`, which is a string, along with the other properties. Of the four steps this one matters most, because the descriptions help Claude understand exactly what each argument does and how to use it.